**How would you lay out the code for a Claude Managed Agents integration? I was planning one `main.py` that does everything on each request.**

Split it into setup and runtime. Setup is a set of definition files for the agent and its environment (the sandbox), synced with `ant apply`, which records the resulting IDs in `claude-lock.json`. Runtime is SDK code that runs on every invocation and only creates sessions from those IDs.

The most common anti-pattern is an unguarded `agents.create()` beside `sessions.create()`, which makes a new agent on every run. If you do want a single Python file, guard the creation step:

```python
if not os.getenv("AGENT_ID"):
    ...  # one-time creation: agents.create(), then save the ID
```

Once `AGENT_ID` is set, later runs skip creation and go straight to the session.